**Q: Here's something that's been nagging me. If Claude uses the bash tool to print a config file and there's a password in it, should I pass the output back as is?**

Remove the password first. An application using the Claude API bash tool should redact credentials and other secrets from command output before returning that output to Claude. Output reaches Claude only when your application sends it in a `tool_result` block with the next request, so the place for redaction is between running the command and building that block.

Redaction is one of several controls to add beyond running the session in a container or virtual machine. The others are allowlist validation, resource limits on the shell process, and logging every command and its output.